**I've worked with a few admin APIs that only report usage. I take it the spend limit part of the Claude Enterprise Admin API is read-only as well, so I can look at limits but not change anything?**

That's mistaken, because admins can make changes too. Through the Claude Enterprise Admin API, an admin can set a per-user override, which is a spend limit specific to one member, and can clear that override. Admins can also act on increase requests, in which a higher spend limit is requested, by approving or denying them. These actions come in addition to the read access, which covers each member's effective limit, where that limit comes from, and spend so far this month.